# Decision guide: compiled policy rules, a dedicated classifier, or a plain prompt

The Claude Cookbook guide "Content policy enforcement with Claude" describes a Python pipeline in which Claude turns a written policy into JSON rules and extracts typed fields from content, and a model-free rule engine issues verdicts. Use the questions below to decide whether that pattern suits a moderation job.

**Are you detecting one category that has an industry-standard taxonomy, such as CSAM or violence?** Choose a dedicated classifier. Compiled rules are a poor fit for this job.

**Is it a one-off classification, with no policy changes ahead?** Write a plain classification prompt, which is simpler.

**Do these statements describe your situation?** They mark a good fit for compiled rules:

- The policy belongs to you and is revised often.
- Submitters or auditors need an explanation for each verdict.
- The same content is checked again for other placements or later policy versions.
- The policy's owners are not engineers.

**What does running it involve?** Compilation happens once each time the policy changes. Field extraction is the single Claude call made for each piece of content, which leaves one prompt to tune when volume is high.

**Which limits come with it?** Keep two of them visible to the people who rely on the verdicts:

- A rule marked `uses_llm_fields` depends on a field that the model judged, such as whether someone in an ad looks under 25. The rule's logic is deterministic, but its input rests on model judgment.
- Clauses listed under `uncompilable` did not become rules. Enforcing them takes systems that this pipeline does not have.